Faster responses are not the only thing to weigh when a Claude API application stops re-uploading its conversation on each call. The feature that makes this possible carries its own data retention terms, and no latency measurement settles whether to accept them. That choice belongs to the developer who owns the application and should be made before the change is adopted. The feature in question is the message thread, enabled through the `thread` request field, and its retention terms appear in the Message Threads documentation.